**Skipped events do not produce a polling error in MCP**

A client that polls for MCP events and only watches for JSON-RPC errors will miss gaps, because skipped events never arrive as an error. The response is an ordinary result with an empty event list, a fresh cursor (the opaque stream position the server moved to) and a flag:

```
{events:[], cursor:<fresh>, truncated:true, hasMore, nextPollMs}
```

This is how poll mode behaves in the Events extension, SEP-3415, created 2026-10-05. The field to check is `truncated` in the result of `events/poll`.